**Names of Anthropic's Analytics cookies**

`ajs_anonymous_id` and `ajs_user_id` are first-party performance and analytics cookies on .anthropic.com and claude.ai, lasting 1 year. Various Google Analytics cookies serve the same purpose. LinkedIn supplies four more on .anthropic.com and claude.ai: `li_giant` (7 days) and `oribi_cookie_test` (session) for conversion tracking analytics, and `oribili_user_guid` (1 year) and `ln_or` (1 day) for analytics. Together these form Anthropic's Analytics category, which is not necessary to deliver the Services.